**Q: I keep getting surprised by what AI nails and what it botches. Does Anthropic's course for builders explain why, or only how to prompt?**

It explains why. AI Fluency for Builders on Claude Academy devotes a lesson called "How AI works" to giving you a working mental model of what generative AI can and can't do reliably. The lesson covers how large language models like Claude are built, the developments that made them possible, and the places where they predictably fall short. The purpose is practical: once you know those limits, you can set realistic expectations for builder tasks and see why they matter for what you choose to build with AI.